Someone on a corporate development team is tidying a slide with three boxes stacked down the left side and two boxes sitting next to each other on the right. The layout looks slightly off, and she cannot say which measurements to compare.

The alignment principles in the pitch-deck skill, part of the Pitch Agent plugin in Anthropic's financial-services repository, list them by arrangement. Vertically stacked boxes must have identical left margin position, bullet indentation, text start position and box width. Horizontally adjacent boxes must have identical top position, internal padding and, where possible, height.

For her left column, that means checking four things across all three boxes: margin, indent, text start and width. For the pair on the right, she compares top edge and padding, and matches the heights if the content allows it.